An agronomy app shows farmers a live view while an agent analyzes soil reports field by field. Helpers visibly start and finish on the feed, yet the notes they write about each field never appear.

The feed is the session's primary stream in Claude Managed Agents (beta), and the helpers are threads of a workflow run, the execution of an agent-written program that runs many agents. Four events of a run's thread reach the primary stream: `session.thread_created`, `session.thread_status_running`, `session.thread_status_idle`, and `session.thread_status_terminated`. Message events are not among them. They stay on the thread's own stream.

To show the field notes, the app takes the thread's `session_thread_id` from those events and streams that thread separately, as it would any child thread. If the app's backend prefers webhooks, the server sends thread webhooks for a run's threads just as for other child threads.